**Maxed-out concurrency and its precondition**

Concurrency in the eval runner should sit as high as the rate limit allows during `/claude-api hillclimb`, the loop that iterates on a Claude-powered app against a fixed eval. The loop can only advance as fast as each pass finishes. One condition comes attached: retries must back off with jitter. In a shared-quota environment, maximum concurrency combined with a hot retry loop (one that retries without such backoff) converts another user's traffic burst into zero-scores in the eval.